**`task_budget` with `total: 100000`, request by request**

`task_budget: {type: "tokens", total: 100000}` gives Claude an advisory 100,000 tokens for one agentic turn (Claude API beta, header `task-budgets-2026-03-13`, supported models such as `claude-opus-5-6`). Take an illustrative security audit with a single `bash` tool. Request 1 spends 5,000 tokens on thinking plus a tool call, leaving about 95,000. Request 2 spends 6,800, made of a 2,800-token tool result and 4,000 tokens of thinking and tool call, leaving about 88,200. Request 3 spends 7,200, made of a 1,200-token tool result and a 6,000-token final report, leaving about 81,000.